A dental-supply distributor's order desk runs on C#, and the same build is deployed to several servers. The developer wants each server's environment to supply AWS settings while the code fixes Claude traffic to US routing.

The Anthropic C# SDK splits things that way for Amazon Bedrock's `bedrock-runtime` endpoint. `AnthropicBedrockClient`, in the `Anthropic.Bedrock` namespace, is constructed from `AnthropicBedrockCredentialsHelper.FromEnv()`, with a throw as the guard when no credentials come back. The region is read from `AWS_REGION`, and the model ID selects the routing:

```csharp
using Anthropic.Bedrock;
using Anthropic.Models.Messages;

AnthropicBedrockClient client = new(
    await AnthropicBedrockCredentialsHelper.FromEnv()
    ?? throw new InvalidOperationException("AWS credentials not configured.")
);

var response = await client.Messages.Create(new MessageCreateParams
{
    Model = "us.anthropic.claude-opus-4-6-v1",
    MaxTokens = 256,
    Messages = [new() { Role = Role.User, Content = "Hello, world" }],
});
```

`AWS_REGION` must be a region covered by `us.`, for example `us-west-2`. Claude Opus 4.6 doesn't support API version `2026-10-21` on Bedrock, so the SDK stays pinned to a version from before that default.